**What is enforced for one organization, at the moment of reading**

A snapshot of an organization's enforced settings from the Claude Compliance API has several guarantees and one gap. It covers a single organization, and it shows resolved values as they stand when the read happens. Each setting turns up at most once, always in the same order relative to the others. The gap concerns individual members: any limit imposed by a member's role does not show up. The object carrying this snapshot is called `SettingRetrieveResponse`, returned by the "Get effective organization settings" endpoint.